To judge whether an analysis is fit for stakeholders, Claude can work through eight steps that open with methodology and assumptions and close with a confidence assessment. Between those ends come a pre-delivery quality assurance checklist, a check for common analytical pitfalls, verification of calculations and aggregations, an assessment of visualizations, an evaluation of narrative and conclusions, and suggested improvements, in that order. This sequence is the workflow of validate-data, a skill in Anthropic's Data Analyst plugin.